**Role of `phone.md` versus `examples/`**

The Phone reference file of the Zoom plugin for Claude, `skills/rest-api/references/phone.md`, is meant for endpoint discovery and inventory: it shows which Zoom Phone API endpoints exist. The rest-api skill also has an `examples/` folder, which the file refers to as `../examples/`. That folder is for orchestration patterns, and it should not be treated as the canonical source of path names.